Priya supports a design agency's staff and keeps a spreadsheet of who has linked GitHub, Google Drive or Slack to Claude. She updates it by asking around, so it is always behind.

Anthropic's Compliance API records these events in its activity feed, `GET /v1/compliance/activities`. An `integration_user_connected` activity means that a user connected to an integration, and `integration_user_disconnected` means that a user disconnected from one. She can request only those two types:

```
GET /v1/compliance/activities?activity_types[]=integration_user_connected&activity_types[]=integration_user_disconnected
```

On both types, `integration_type` names the kind of integration, for example "github", "gdrive", "slack", or "mcp" for a remote MCP server. These values are examples, not a closed list. The field is optional and can be null, so Priya's script needs an "unknown" category. It should also keep paging until `has_more` is `false`.